The help desk at an outpatient surgery center had prepared every laptop carefully, and the center's Primary Owner applied the HIPAA configuration to its Claude Enterprise organization on Friday. On Monday, an office manager reported that she couldn't use Cowork in Claude Desktop to organize her files.

One likely cause is the change itself: applying the HIPAA configuration can turn Cowork off. For that reason the Cowork (local mode) setup, which covers local Cowork sessions in Claude Desktop, has a step that comes after the configuration is applied. The administrator checks that Cowork is on and confirms the HIPAA configuration in Claude Desktop.

Checking that Cowork is on needs an Owner of the Claude organization, so the help desk lead has to ask an Owner. Arranging that request before the configuration is applied lets the check happen right afterward.